**Amazon Bedrock and Vertex AI: data collection in Claude's Office add-ins**

Amazon Bedrock and Google Cloud Vertex AI each set the terms under which Anthropic collects information when Claude's Office add-ins use that platform, whether directly or through a gateway. Anthropic has no access to the customer's AWS or Google instance, including the prompts or outputs it contains. It does not train generative models with that content or use it for other purposes. Metadata is the exception: Anthropic can access items such as tool use and token counts, and it uses them for analytics and product improvement.